Every citation gets flagged as unverified when Anthropic's law-student plugin has no research tool connected, by the plugin's own statement, and the student is then expected to cross-check against a casebook or bar-prep service. So before a first citation-heavy case brief or IRAC practice session, students are advised to connect a research connector if they have one. In Cowork the path is Settings → Connectors. The `cold-start-interview` skill in the claude-for-legal repository gives this advice and names CourtListener as the connector.